Level 3+ resources are the files bundled inside an Agent Skill on Claude Platform beyond its metadata and main instructions. Their token cost is nothing until Claude accesses them. What happens on access depends on the kind of file. A reference file is loaded into context when Claude reads it. A script is executed through bash, and context receives the script's output alone.